**How far to trust the Activity Feed after a `503`**

`503`, returned by a request that changes a Claude Tag Bundle, means the Activity Feed might not match what was stored. The mismatch depends on the part of the Bundle:

- Repositories: an event can appear with an empty list of repository changes.
- Plugins: there might be no event.
- Credentials and domain entries: events can appear even if nothing was stored.

Reading the Bundle's repository lists, plugin list, credential list or domain entries shows the actual state. The Claude Tag API is in beta for Claude Enterprise organizations only.